To print an invoice's number, date and total as separate fields, a Python program describes them in a Pydantic class and sends the invoice text to `claude-opus-5-6` through the Anthropic SDK:

```python
import anthropic
from pydantic import BaseModel

class Invoice(BaseModel):
    invoice_number: str
    date: str
    total_amount: float

client = anthropic.Anthropic()
invoice_text = "Invoice #12345\nDate: 2024-01-15\nTotal: $500.00"

response = client.messages.parse(
    model="claude-opus-5-6",
    max_tokens=4096,
    output_format=Invoice,
    messages=[
        {"role": "user", "content": f"Extract invoice data from: {invoice_text}"}
    ],
)

print(response.parsed_output)
```

The call sets `max_tokens` to 4096, hands over the class as `output_format`, and places the text in a user message. The last line displays the extracted data. This schema-following behavior is the Claude Platform feature named structured outputs.